**What is Claude's code execution tool actually good for?**

*Our team has been using the Claude API for summaries and it's gone nicely. Now my manager wants number crunching and some files as output. A colleague mentioned code execution, but I can't tell if it fits. What do people use it for?*

It fits that request. The code execution tool on Claude Platform is meant for three kinds of work: analyzing data, generating files, and iterating on solutions. Claude does that work by running Python and Bash code in a sandboxed container. Your number crunching falls under data analysis, and your output requirement falls under file generation.

Code execution is a server tool, one that the API runs for you. All server tools support batch processing, and running analysis code over many files is a common batch workload.